**What reporting can I get out of the Zoom Workforce Management API? I'm mostly after agent adherence numbers.**

Adherence data is one of the two things covered by the Reports tag. The Workforce Management reference in the Zoom plugin, part of Anthropic's knowledge-work-plugins repository, lists these Reports endpoints:

```
GET /workforce-management/reports/adherence/agents
GET /workforce-management/reports/schedules/agents
```

The first lists agents' adherence data, and its operation ID is `listAdherenceAgents`; that is the one you want. The second lists all schedule agents, under the operation ID `listScheduleAgents`. Both are GET requests, and each path is appended to the API's base URL, `https://api.zoom.us/v2`.